**Q: Is Legacy ZDR just another name for HIPAA readiness on Claude in Microsoft Foundry? I see them mentioned side by side.**

They are separate data handling arrangements, and each one has to be requested.

Legacy zero data retention (Legacy ZDR) is available to eligible customers on request, subject to Anthropic's approval. HIPAA readiness is meant for organizations that handle protected health information (PHI), and Claude in Microsoft Foundry counts as an eligible service only if the organization meets the requirements.

A model-level rule applies too. Covered Models, including Claude Opus 5.6, require 30-day data retention unless you qualify to use them with zero data retention, which is a question for your account team. Review Foundry's data handling requirements before sending data under either arrangement.